**Worked example: denying a tool call and redirecting the agent**

Priya has a Claude Managed Agents session whose tools run under an `always_ask` policy, and she attaches to it with the ant CLI:

```bash
ant beta:sessions connect sesn_011CZkZAtmR3yMPDzynEDxu7
```

The terminal view shows earlier messages and tool calls, each call labeled with its duration and outcome. The status bar, which indicates whether the session is running, idle, or waiting for approval, switches to waiting for approval. Her input line now reads **Allow tool call?**

That prompt appears in two situations. One is Priya's case, an `always_ask` policy. The other is an `auto` policy when the server reaches no determination about the call.

Tool inputs and results, token usage, and status events belong to the view's detail, which Ctrl+O toggles. Launching with `-v` would have displayed them from the outset. With detail shown, Priya has seen that the call targets the wrong file. Of the three options (**Yes**, **No**, and **No, and tell the agent why**), she takes the third and types "Edit the staging config, not the production one." The CLI sends a `user.tool_confirmation` event with her sentence as its `deny_message`.

The agent resumes, and she presses Page Up to reread an earlier result. Scrolling up pauses live following, so she presses End to catch up. Noticing the agent heading in the wrong direction, she hits Esc, which sends `user.interrupt`. She then writes a two-line instruction, using Ctrl+J for the line break (Alt+Enter does the same), and presses Enter to deliver it as a `user.message` event.

Had the session been `terminated` or deleted, the view would have been read-only.